# Artifacts in Claude Code: what they are and what they are built from

On June 18, 2026, Anthropic announced that Claude Code supports artifacts. An artifact, in this sense, is a live, interactive web page that captures the work a Claude Code session has in progress. It can be shared with a team, and it updates as the session continues. A session might be investigating an incident, refactoring a service or analyzing months of data, and the artifact turns that work into something other people can open and explore. Anthropic's examples include pull request (PR) walkthroughs, system explainers, dashboards that can be filtered and sorted, and release checklists that fill themselves out as work gets done.

The raw material for an artifact is the full context of the session. That context has three named parts: the codebase, the connectors, and the conversation itself. Because Claude Code draws on what already exists, the user does not have to wire up data sources or stand up infrastructure. The user asks for a page, and Claude Code builds it.

Anthropic illustrates the combination with a single incident page. From the code come a failing test and the function behind it. From a connected monitoring tool comes the error spike. From the session that was just run comes the reasoning about the root cause. Each of the three kinds of context supplies one part of the page.

The stated purpose is collaboration. According to Anthropic, artifacts make shared work easier to collaborate on, so that teams "can spend more time building and less time communicating status updates."